A buyer hoping for a sharper price asks Claude to write to a slow supplier and mention what a rival just bid. The supplier-quote-request skill in the Claude for Manufacturing plugin, published in anthropics/claude-plugins-official, tells Claude to draft the chase email without the competitor's figure and to say why. It treats this as the same leak as revealing the incumbent's price, meaning what the plant pays its current supplier, which would hand a bidder the number to land just under. The same buyer then notices that one bid is in euros and another in dollars and asks which is cheaper. For bids in two currencies, the skill performs no conversion and does not rank those bids against each other.